**Fork PR. Check title says "No classifier result counts on this commit". What does that mean?**

That title on the **Claude Approvals** check can appear on a pull request from a fork when no maintainer has vouched for a commit yet and a rule in the policy uses a classifier, such as Code Review or a custom classifier. Until someone with write access vouches, Claude Approvals doesn't count any classifier's answer on a fork's pull request, and the title reports that state.

To clear it outside observe mode, ask a person with write access to read the change and post a comment whose only text is `@claude approvals rerun` plus the latest commit's full SHA. After that, classifiers can run for that commit, and those runs are billed.